"No reorder needed" is the required answer in Anthropic's StockPilot inventory workshop whenever a product's stock on hand equals or exceeds its reorder point, written as `on_hand ≥ reorder_point`. Claude is instructed to stop at that point and go no further through the rules. A reorder is called for only when stock is strictly below the threshold, `on_hand < reorder_point`. This check is the first decision rule in the reorder-policy skill, found in the `anthropics/cwc-workshops` repository.